To identify which Claude Agent SDK pattern a program uses, look at what carries out the task. One agent moving through the steps in order is called a single agent. A lead agent that spawns workers is using subagents. A JavaScript script, authored by Claude and executed in the background by the Claude Code runtime, is known as a dynamic workflow; Python users get that one with `claude-agent-sdk` 0.2.90 or later.